**Getting observability data out of a self-hosted Managed Agents server**

To monitor a self-hosted Claude Managed Agents server, you supply the destination and the storage yourself. The server retains no trace or metric, so their lifetime is whatever your collector and tracing backend allow. Nothing is recorded at first, and after you enable recording, the data travels only where you direct it. Metrics can also be exposed through a Prometheus endpoint. Turning traces and metrics on and choosing where they're sent are both done with the standard OpenTelemetry environment variables.